The tax-season-organizer skill in Anthropic's Small Business plugin closes its 1099 prep package with a next steps checklist of action items for the accountant:

- Collect missing W-9s
- Confirm unknowns
- Review near-threshold payees, meaning those paid USD 400 to USD 599
- Verify corporation exemptions
- Confirm 1099-K overlap handling
- File by January 31